Each `model_group` entry in Claude Platform's Rate Limits API holds the limits for one set of models, and no model string belongs to two such entries. Whatever string you pass as the model to the Messages API appears in exactly one of them. To identify the rate limit group for `claude-opus-4-6`, for instance, list the entries and check each `models` list for that string. The entry that contains it is the single group the model counts against.